Short on time, a paralegal editing a Claude for Legal plugin considers adding a single reminder line telling the model to keep related legal rules in mind, instead of spelling those rules out. The contributing guide in Anthropic's anthropics/claude-for-legal repository asks for more. Its instruction is "Put the doctrine in the skill," and what goes in should be the actual checklist, not a pointer to "and also think about." It gives two illustrations: if a skill's mode covers patents, it should cover design patents, and if it covers overtime, it should cover the regular-rate formula. The rule follows from the guide's design principle that `SKILL.md`, the step-by-step file for one skill, should tell the model what to do directly, leaving the shared guardrails in `CLAUDE.md` to catch what was missed. She drops the reminder and writes the items out.